Some tool failures should end an agent run instead of going back to Claude, which is where the beta SDK tool runner sends them by default. Overriding that default means fetching the results inside the loop, on a message whose `stop_reason` is `tool_use`, before they leave for the API. From there you have two options: abort with an exception, or write a log entry and let Claude deal with the failure. Python code fetches the results with `runner.generate_tool_call_response()`, and TypeScript code uses `await runner.generateToolResponse()`.